**What the Razorpay plugin for Claude does**

The Razorpay plugin for Claude lets users query payments, orders, refunds and settlements through natural conversation. Its listing in the Claude marketplace names four further tasks: tracking QR code transactions, monitoring payment links, reviewing payout history and generating settlement reconciliation reports. The listing says that all of this happens "without leaving your AI workflow".